**The `*/list` methods in MCP**

The `*/list` methods are how a Model Context Protocol (MCP) client discovers which primitives a server has available. Each server primitive type (tools, resources and prompts) has such a discovery method. With tools, for instance, a client calls `tools/list`, provides the listed tools to a model, and then uses `tools/call` to execute the ones that the model calls. This design allows listings to be dynamic.